Three close-call questions arise when Claude API configurations (combinations of model, effort and thinking) are compared for speed on an eval. Is this quality score near enough to the bar to need a further pass? Is this cost per task near enough to the limit to be treated as inside it? How far under the bar means elimination in the quick first pass? A measured latency search answers the first two with the noise, measured by running the baseline twice side by side, and one example answer to the third adds a few points to the quality noise.